The preservation demand skeleton belongs to the `/demand-draft` skill in the litigation-legal plugin of Anthropic's claude-for-legal repository, and it is used when no seed doc is provided as a template. Its eight parts start with the parties and the dispute anticipated. Scope lists categories of documents, data, systems and communications. Custodians are named individuals expected to have relevant material, and a date range follows. The affirmative preservation obligation is to suspend auto-delete, preserve metadata and preserve devices. Consequences of spoliation are adverse inference, sanctions and fee-shifting. An acknowledgment request and a signature block finish the letter.